**Turn 8 succeeded, turn 9 was rejected**

Someone edits an early user message in a conversation with Claude Opus 5.6. Turn 8 goes through because it asks the Claude API to drop invalid thinking. Turn 9 sends the same blocks with the same edit but omits that instruction, and it gets a 400 error. Nothing was repaired on turn 8: the blocks still fail the prefix check for as long as the edit remains. The instruction, `"drop_block"` in `thinking.block_binding.prefix_mismatch_behavior` under beta header `thinking-binding-controls-2026-08-01`, applied only to the request it was on.